Marta leads a platform team at a logistics company on a Team plan. She wants her developers' Claude Code cloud sessions to execute on machines that her team operates, but she has not found the setting that allows it.

The feature she needs is Claude Code self-hosted environments, in which a runner process executes cloud sessions on an organization's own hosts. It is in public beta, and it is offered on Team and Enterprise plans. Enabling it is a job for an Owner. Marta therefore asks an Owner of her organization to open the **Cloud environments** admin page at claude.ai/admin-settings/cloud-environments and turn on **Allow self-hosted environments**. If Marta holds the Owner role herself, she can switch the setting on without asking anyone.